An app built on the Zoom Video SDK UI Toolkit can run its own code when a session is joined or closed, and it can close a session itself. Reacting is done by passing a callback to `uitoolkit.onSessionJoined` or `uitoolkit.onSessionClosed`. Closing is done by passing the container element to `closeSession`. The React example in the Zoom plugin's `ui-toolkit/web` skill, which keeps the toolkit in `uitoolkitRef` and the element in `containerRef`, uses all three:

```typescript
uitoolkit.onSessionJoined(() => console.log('Joined'));
uitoolkit.onSessionClosed(() => console.log('Closed'));

// in the effect's cleanup function
uitoolkitRef.current.closeSession(containerRef.current);
```